**Which permissions does scheduled work in Claude Tag use?**

To understand the access behind Claude Tag's standing work, look at the channel where it was set up. When Claude lists a channel's scheduled jobs and watches on request, that list doubles as a view of permissions: it shows the work that runs using the channel's credentials. The reason is that the channel's credentials are what Claude Tag routines run with.